**Who wrote "Product development in the agentic era," and what is it about?**

Jess Yan, the product manager for Claude Managed Agents, wrote it as an article on claude.com. It is a first-person account of how she uses Managed Agents, the product she manages, to unblock herself and free up time to hone the craft of product management. Yan covers how prototyping with Claude Code changed API design on her team and how she divides her workflow across Anthropic's products. She also gives three example agents she built: one for adoption analytics, one for developer sentiment monitoring and one for demo building. Her stated aim is to share "a few patterns you can borrow for your own workflows."